Every database password at a recipe-app company goes through its standard secrets process, and every production service pages someone when errors spike. The stack that privately connects Claude to the ingredient-pricing tools began as an experiment and got neither treatment.

Both habits should extend to an MCP tunnel on Claude Platform (research preview). For credentials at rest, the operator applies the organization's own secrets-management practices to the private keys and tunnel tokens. On Docker Compose, the keys live in `data/`, and the token lives in `data/tunnel-token` (programmatic flow) or the shell environment (manual flow). On Helm, the credentials are Kubernetes Secrets.

For monitoring, the team sets alerts on three kinds of signal from the tunnel stack's logs: warnings, errors and unusual traffic patterns. Logs also matter after an incident, because proxy, cloudflared and MCP server logs are inspected before a replacement tunnel goes online.